The `tres-erp-rule-suggestions` skill, part of the TRES Finance plugin, limits every inventory rule to one asset class. It warns never to put multiple asset classes in a single inventory rule, because doing so breaks reconciliation, and it says each significant asset class gets its own rule. An inventory rule is one that sets `inventory_account`. This `rules.json` rule follows the pattern, naming only Ethena:

```json
{
  "name": "ENA Inventory",
  "conditions": {
    "asset_class": [{"name": "Ethena", "verification_status": "verified"}]
  },
  "accounts": {
    "inventory_account": "019cb750-28f8-72b7-8af0-8c9fba1d7555"
  },
  "is_ignore": false
}
```